Halfway through a software trial, a program manager is trying to judge whether staff actually rely on the new tool or merely tolerate it. Time-saving figures tell her part of the answer, and she is looking for a more human signal.

Nayid Orozco, AI Solutions and Delivery Manager at the humanitarian organization Prosper Global, found one during that organization's pilot of Claude. In the Prosper Global customer story on claude.com, he recalled the reaction that stuck with him: a colleague in monitoring, evaluation, and learning (MEL) said their biggest worry was that Claude might go away after the pilot. Orozco took that worry as a measure of adoption. "When the loudest complaint is fear of losing the tool, that tells you something about how embedded it had become," he said. It is his recollection of one colleague's remark, reported alongside the pilot's survey of 42 users.